A game studio wants its build-debugging assistant to do its work on the studio's own machines. An engineer starts sketching a worker process from scratch, then wonders whether the SDK ships one and where it might be imported from.

It does. For self-hosted environments in Claude Managed Agents (beta), the worker class is called `EnvironmentWorker`. The class name is the same in all three languages, but the import location differs. Python provides it in `anthropic.lib.environments`:

```python
from anthropic.lib.environments import EnvironmentWorker
```

TypeScript code imports it from `@anthropic-ai/sdk/helpers/beta/environments`. Go code takes it from `anthropic-sdk-go/v2/lib/environments`.

Only the TypeScript path contains `helpers/beta`, while Python and Go both end in a `lib` and `environments` pair. If the studio's tooling mixes languages, each service needs the path for its own SDK.